# Decision guide: Claude Office add-in history has disappeared on Windows

When a Windows user reports that their Claude Office add-in chats are gone, the export-data guide of the claude-for-msft-365-install plugin recommends checking one case first, because it needs no recovery at all.

**Is Office signed into a different account?** The add-in's storage path on Windows contains the signed-in Office account:

```
%LOCALAPPDATA%\Microsoft\Office\16.0\Wef\webview2\<account>\2\[n]\EBWebView\
```

The `<account>` segment is a GUID whose ending shows the account type. `_ADAL` marks a work or school account, and `_LiveId` marks a personal Microsoft account. If the chats were created under one account and Office is now signed into another, the add-in reads a different folder and the history only appears to be missing. Sign back into the original account and the history returns by itself, with nothing to copy.

**Which accounts have folders on this PC?** Run the export script with no arguments. It lists the account folders that exist on the machine and labels each one.

```powershell
.\scripts\export-addin-data.ps1
```

**Can the scripts write an export back?** No, and this is deliberate. Neither `export-addin-data.ps1` nor its macOS counterpart `export-addin-data.sh` puts data back, because writing into Office's storage risks damaging a working setup and because the right move depends on why the data went missing.

**What if the data on the device is really lost?** Keep any export you made, since it is your copy. Anthropic support cannot restore it into the add-in for you, and no steps have been published for loading an export back in.